**Steering how Claude points at things**

A developer who wants fewer fragile pixel clicks on a well-structured site has two levers: the prompt and the content the application returns from tool calls. With the Claude API's browser use tool, a supported model such as `claude-opus-4-8` picks its targeting method from what the page offers, influenced by those levers. Where a usable accessibility tree exists, tags like `ref_2` survive reflows and reach controls a pointer hits poorly. That method is reference targeting; coordinate targeting remains the fallback for content missing from the tree.